Microsoft Foundry (hosted on Azure) has the shortest model list for client-side fallback, the Claude SDK middleware that retries a refused request on your fallback models. The feature is in beta there on the Messages API, and only for Claude Opus 5.5, Claude Opus 5, Claude Sonnet 5.6, Claude Sonnet 5.5, and Claude Haiku 5.5. Microsoft Foundry (hosted on Anthropic) supports a longer list of twelve models.